Priya maintains internal tooling at a company that keeps its repositories on `ghe.example.com`, not on github.com. She asks Claude Code to list the open pull requests through the GitHub command-line tool, and the attempt comes back with `GH_HOST names a host other than github.com`.

In Claude Code, the fix is to ask Claude to pass `--hostname <host>` on the `gh api` command, so that the host is written on the command itself:

```bash
gh api --hostname ghe.example.com repos/my-org/my-repo/pulls
```

A sibling message, `GH_REPO names a host other than github.com`, needs one more step. Besides adding `--hostname`, Priya would have Claude replace the `{owner}` and `{repo}` placeholders in the command with real names, such as `my-org` and `my-repo` in the example above.